While tidying network settings for a Claude Science rollout, an IT lead who is an Owner on a Claude Enterprise plan spots the host of the company's internal package mirror in a list of extra domains. He considers deleting it, thinking the list only affects science code running in the cloud.

The list reaches further than that. On Team and Enterprise plans, **Domain allowlist** and **Additional allowed domains**, found in **Organization settings > Capabilities**, also apply to Cowork tasks and to the virtual machine on members' computers. A change made with Claude Science in mind affects those places too.

If members use a package mirror there, its host should stay in **Additional allowed domains**. The IT lead checks whether anyone relies on the mirror, learns that several engineers do, and keeps the entry.